**Briefing: Value, Delivery, and Modernization Findings for Claude Code**

**Subject:** Results from the IDC Business Value Solution Brief for Claude Code, a study of four U.S. organizations. Anthropic sponsored the study and shared its findings on December 3, 2026. The findings below are IDC's and describe those four organizations.

**Estimated dollar value.** IDC put the worth of the time saved with Claude Code at $49.6 million per organization per year. The figure is an estimate expressed in developer staff-time value, and it is based on the average of 1,063 developers per organization among the companies studied.

**Software delivery.** The study describes what changed in the delivery process once teams were using Claude Code. Features were developed faster, and each application saw more releases per year.

**Onboarding.** Getting up to speed on legacy code, or on code that was unfamiliar, took less time. The study also reports that fewer escalations were needed along the way.

**Modernization.** Initiatives to modernize or migrate code moved over 50 percent faster on average across the four organizations. According to the study, migrations that had long been deferred were now in reach.

**Access.** The full report is obtained by filling out a form on Anthropic's article "Understanding the business value of Claude Code," which also links to a report snapshot.